At creation time, `injection_location` on a Claude Managed Agents (beta) `environment_variable` vault credential resolves according to whether the object is present at all. The object chooses which request parts, `header` or `body`, receive the secret.

- Object supplied: each field left out of it becomes `false`. Sending `{"header": true}` therefore yields a credential with body substitution off.
- Object left out: `header` and `body` are both enabled.

These defaults apply to create requests only, because updates merge fields one at a time.